**Ask Vazen: a briefing on the retail analytics plugin for Claude**

Ask Vazen is a plugin listed in the Claude marketplace at claude.com/marketplace/plugins/ask-vazen. Its listing describes it in one line: "Conversational analytics on your Vazen retail data: shelf, sales and shopper data." The data in question is the user's own Vazen retail data, and it falls into those three kinds: shelf data, sales data and shopper data. The listing carries an "Add to Claude" link, which opens in a new tab.

Two components are included in the plugin.

The first is a connector named Vazen, which connects to mcp.vazen.com.

The second is a skill named present-retail-data, which sets how to present retail figures. According to the listing, it covers the following:

- It covers four kinds of figure: money, percentages, shares and counts.
- It covers two aspects of charts: their colours and their layout.
- It covers naming where the figures in an answer came from.

The listing also states when present-retail-data applies. The skill is meant for use whenever an answer reports sales, space, share or shopper figures.

The two parts of Ask Vazen therefore have separate jobs. The Vazen connector is the link to mcp.vazen.com, while present-retail-data governs the way retail numbers and charts appear in an answer.